**What a retry may and may not rewrite**

A customer-support bot on claude-sonnet-5-6 rebuilds each request before retrying a refusal on another model. The rebuild stamps the current time into the system prompt and reorders the JSON keys. Its credit tokens fail to redeem.

Fallback credit (Claude API beta `fallback-credit-2026-07-01`) checks the retry against the refused request. These fields must match: `system`, `messages`, `tools`, `tool_choice`, `thinking`, `cache_control`, `output_config`, `mcp_servers`, `context_management` and `container`. These can change: `model`, `max_tokens`, `stop_sequences`, `stream`, `metadata` and `service_tier`.

The new timestamp is the cause, because it alters `system`. The reordered keys are harmless: the API compares parsed requests, so JSON key order and formatting whitespace don't matter. The bot should store the refused request body, copy it, set `model` to a permitted fallback model, and add `fallback_credit_token`.